**Worked example: mapping a product chatbot onto "Building with the Claude API"**

Priya is a software engineer who must add a chatbot to her company's production application. It should answer questions about product manuals. She fits the audience of the Claude Academy course "Building with the Claude API", which targets engineers integrating Claude into chatbots, automation tools or AI-powered features. She notes that the course is retiring soon, then matches each requirement to its content.

1. **Users ask follow-up questions.** The course teaches single and multi-turn conversations with proper message formatting and context handling. It also covers API key management, request configuration, and control of model behavior through temperature, response streaming and structured output formats.
2. **Answers must draw on a large set of manuals.** This is retrieval-augmented generation (RAG), in which relevant text is retrieved and supplied to the model. The part "RAG and Agentic Search" is an implementation guide for production RAG systems. Priya will find text chunking, embeddings, hybrid search with BM25 and multi-index architectures there.
3. **Some manuals are PDFs with pictures, and answers should point to their origin.** PDF processing, image analysis and citation generation are among Claude's extended features that the course covers, along with extended thinking mode.
4. **The bot needs to check stock levels and look things up online.** Claude's tool use capabilities extend functionality, and the course shows how to integrate custom tools and web search.
5. **Replies should arrive quickly.** The course teaches prompt caching strategies that optimize API usage and reduce latency.

All five of Priya's requirements have a matching topic.